A developer building a hotel front-desk chatbot on Claude Sonnet 5.5 wants replies without a reasoning step. He sends `thinking: {type: "disabled"}`, and the Claude API returns a 400 that begins:

```
To turn thinking off on this model, send "thinking": {"type": "between_tools"} ...
```

Claude Sonnet 5.5 has its own switch for turning thinking off, the `between_tools` type:

```json
{
  "thinking": {"type": "between_tools"},
  "output_config": {"effort": "high"}
}
```

Three conditions come with it. Effort, the depth setting in `output_config.effort`, must be `high` or below. The `thinking` object can hold no other field. Effort also cannot be changed per message. If the chatbot can't meet those conditions, the alternative on Claude Sonnet 5.5 is to keep thinking on and choose a lower effort.